**Where does the effort setting go when I classify tickets with Claude Haiku 5.5? I expected a top-level `effort="low"` argument next to `model`.**

In Anthropic's Python ticket routing example, effort sits inside the `output_config` parameter of the Messages API call. You pass a dictionary whose `effort` key is `"low"`:

```python
message = client.messages.create(
    model="claude-haiku-5-5",
    max_tokens=2048,
    output_config={"effort": "low"},
    messages=[{"role": "user", "content": classification_prompt}],
)
```

In this snippet, `client` is an `anthropic.Anthropic()` instance and `classification_prompt` is your prompt with the ticket inserted. At `low` effort, Claude Haiku 5.5 handles simple, high-volume requests such as classification. Both the deployment and evaluation versions of the example use `output_config={"effort": "low"}`.